Lena maintains a Linux tool that pulls unprocessed audio and video out of Zoom meetings. A client now wants it on Windows at 720p, and she wonders how much C++ she must rewrite.

According to the Raw Recording guide in the Zoom plugin, a partner-built Claude plugin in Anthropic's knowledge-work-plugins repository, Windows uses the same raw data API as Linux. She subscribes to raw data after joining the meeting. The guide's Windows example also sets the video resolution with `setRawDataResolution(ZoomSDKResolution_720P)` on the helper from `GetRawdataRendererHelper()`, and does so before subscribing to `RAW_DATA_TYPE_VIDEO`:

```cpp
auto* pRawDataHelper = GetAudioRawdataHelper();
pRawDataHelper->subscribe(new AudioRawDataDelegate());

auto* pVideoHelper = GetRawdataRendererHelper();
pVideoHelper->setRawDataResolution(ZoomSDKResolution_720P);
pVideoHelper->subscribe(userId, RAW_DATA_TYPE_VIDEO, new VideoRawDataDelegate());
```

`AudioRawDataDelegate` and `VideoRawDataDelegate` are the callback classes that receive the audio and the video frames, as on Linux.